**Q: Surely upgrading the Claude model matters far more than tidying up an old prompt? I was planning to skip the prompt review.**

A measured migration from an older Claude model and prompt to a current model says otherwise. With a heavily dated, extended prompt, the model upgrade alone barely moved accuracy, while auditing that same prompt recovered more than ten times the gap. The milder arm of the same migration, where only light cruft had been planted in the prompt, measured a gap of about 2×. The multiple therefore scales with how dated the prompt is. These figures show the shape of result to expect on a Claude API app, and you should re-measure on your own eval.